**Safety briefing: the Browser Automation Demo with Claude**

**Subject.** This briefing covers the safety guidance in the README of browser-use-demo, the quickstart in Anthropic's claude-quickstarts repository that lets Claude operate a browser through Playwright.

**Nature of the risk.** According to the README, browser automation poses unique risks that are distinct from those of standard API features or chat interfaces. Those risks are heightened when the tool interacts with the internet.

**Suggested precautions.** The README offers four to consider:

1. Run the browser in an isolated virtual machine or container with minimal privileges, to prevent direct system attacks or accidents.
2. Avoid giving the model access to sensitive data, such as account login information, to prevent information theft.
3. Consider an allowlist of domains, to reduce exposure to malicious content.
4. Ask a human to confirm decisions that may have meaningful real-world consequences, and any task requiring affirmative consent, such as accepting cookies, executing financial transactions or agreeing to terms of service.

**Prompt injection.** The README warns, without naming a particular model version, that in some circumstances Claude will follow commands found in content even if they conflict with the user's instructions. Instructions on webpages or inside images may override what the user asked or cause mistakes. The suggested response is to isolate Claude from sensitive data and actions.

**End users.** Developers are asked to inform end users of relevant risks and obtain their consent before enabling browser automation in their own products.

**Within the demo.** The browser runs in an isolated container, yet the README still tells users not to enter personal credentials or sensitive information, and to be cautious about the websites they visit because some may have anti-automation measures.